When no version number appears in a session create request and the agent is identified only by its ID string, Claude Managed Agents (beta) uses the latest version of that versioned agent. The request also has to identify the environment in which the agent instance will exist. Both IDs go to the Python method `client.beta.sessions.create` (developers on Amazon Bedrock should expect most such samples to require adjustment):

```python
session = client.beta.sessions.create(
    agent=agent.id,
    environment_id=environment.id,
)
```